**Questions from a new team member about refused Claude API requests**

*Can I tell what kind of refusal I received?*
Yes. Look at the refusal category. Anthropic specifies three things for each value: what it covers, how to handle it and which models return it. The last point lets you match category values to the models that your application calls.

*Where do I turn on server-side fallback?*
In the request itself. Server-side fallback lets another attempt take over a refused request, and you configure it with the `fallbacks` field. The field has rules of its own, including how the settings of each attempt resolve and how it works with other features.

*We stream our responses. Is that case covered?*
It is. The contents of a response after a server-side fallback are defined with streaming and without it. Use the definition that matches how your application reads responses.

*Does anything matter on the following turn?*
Yes. For server-side fallback, the Claude API also specifies what to send back on the next turn. Code that builds the conversation for the next request should follow that specification.

*What is the middleware that I saw in another team's repository?*
That is probably client-side fallback, which Claude Platform provides as middleware in the SDKs. It follows its own retry rules.

*Can I reuse their middleware setup?*
Check which SDK they use first. Each SDK has its names and options for the middleware, and the middleware differs by language, so a setup written for one language needs to be verified against the SDK for yours.